**You know the marketplace's name but need its ID**

Uploading into a plugin marketplace, or narrowing the plugin list to it, calls for its ID, and an empty marketplace has no plugin to read that from. Listing marketplaces through the Claude Enterprise Plugins API supplies it, except for a library marketplace in which nothing has yet been created via claude.ai or the API. The Python SDK pages through `GET /v1/organizations/plugin_marketplaces` by itself, and `retrieve` then loads one by ID:

```python
import anthropic

client = anthropic.Anthropic()
marketplaces = client.organization.plugin_marketplaces

for m in marketplaces.list(owner_type="organization"):
    if m.name == "engineering-tools":
        print(marketplaces.retrieve(m.id).id)
```